ASAPP's GenerativeAgent, an automated customer service solution powered by Claude, produces interactions that Anthropic's case study describes as convincing. The study reports two signs of this. Customers often ask in the middle of a conversation whether they are speaking with a real person, and they say "thank you" to GenerativeAgent at the end.